**Q: Which phrases are listed as triggers for the Zoom Meeting SDK skill?**

The `build-zoom-meeting-sdk-app` skill, part of the Zoom plugin in anthropics/knowledge-work-plugins, lists its trigger phrases under `triggers` in its frontmatter. Several concern building an embed or a bot: "embed zoom meeting", "add zoom to website", "meeting sdk", "join meeting programmatically" and "meeting bot". Others describe failures: "join meeting failed" and "joining meeting timeout". The list also includes "waiting room" and "hide meeting password".

The remaining entries are "embed meeting", "integrate meeting", "meeting in web app", "meeting in website", "bot joins meeting" and "hide meeting info".